Every request from a chess coaching site began failing with a 400 error right after one edit. The developer had changed the `thinking` field in a streamed Messages API call to `{"type": "adaptive", "display": "titles"}` and touched nothing else.

That display value turns on thinking titles, the short status lines that say what Claude is working on while it thinks. The feature is in beta, and `"titles"` returns a 400 error when the beta header is missing. The `thinking-display-titles-2026-12-01` beta has to go with each request. In the Python SDK, the call to `client.beta.messages.stream` needs both arguments:

```python
betas=["thinking-display-titles-2026-12-01"],
thinking={"type": "adaptive", "display": "titles"},
```

Thinking titles are eligible for zero data retention, with restrictions that apply to Covered Models. They aren't eligible for HIPAA readiness: in a HIPAA-enabled organization, sending this header itself returns a 400 error.